**`Claude Code is being updated by npm on this machine`**

`Claude Code is being updated by npm on this machine` is the failure message shown when opening or dispatching a background session runs out of waiting time while another Claude Code process is downloading an npm update. Version 2.1.257 set that wait at up to two minutes while the install runs. Before the release, the limit was ten seconds, so the open failed with `Couldn't start the background service` even though the download was still in progress. Background sessions are opened and dispatched from agent view (`claude agents`), which is in research preview.